**Catching silent resizing in a coordinate pipeline**

Resizing images yourself protects Claude's coordinates only while the pipeline keeps producing correct sizes. Adding another image source, or switching to a model in a different resolution tier, can quietly restore server-side resizing. To make that drift show up as an error, mark the image block in the Messages API request with the optional `transformations` field:

```json
{
  "type": "image",
  "source": { "type": "base64", "media_type": "image/png", "data": "..." },
  "transformations": { "oversized_image": "error" }
}
```